A script that has AWS credentials and also sends its own requests to Claude Platform on AWS usually has no reason to mint a bearer token first. It can sign those requests with AWS Signature Version 4 (SigV4), which is generally less work. The picture changes when the caller, for example an LLM gateway, runs apart from whatever holds the AWS credentials. In that case the credential holder generates a time-limited token and passes it along, which is the job of a short-term API key.